# Troubleshooting: Claude Code agent view will not start or ignores the keyboard

Agent view (`claude agents`, in research preview) is the Claude Code screen for background sessions. Opening or dispatching those sessions depends on a process called the background service. Several startup problems were addressed in specific releases, so each symptom below is matched to a version.

**`EACCES: permission denied` on an npm installation.** The service can fail to start while `npm install -g @anthropic-ai/claude-code` is replacing the binary. Claude Code v2.1.246 began waiting up to ten seconds for the install to finish and retrying before it reported this error. Version 2.1.257 later extended the wait to as much as two minutes when a session is opened or dispatched while another Claude Code process is downloading an npm update.

**The service process prints an error and dies.** Version 2.1.246 made Claude Code report the failure and quote the first error line that the service printed.

**The machine slept during startup.** The same release retried the start once instead of failing.

**The service is alive but slow to accept connections.** The wait for a newly started service in this state rose from 45 seconds to about two minutes in v2.1.246.

**The starting directory was deleted or moved, on macOS or Linux.** Version 2.1.246 started the service from the user's home directory, so a missing starting directory no longer blocked the start.

**Keys do nothing on Windows.** An earlier program can leave a terminal tab in win32-input-mode. Releases before v2.1.248 did not decode the key records that such a tab sends. Version 2.1.248 made `claude agents` respond to the keyboard when it is launched in that kind of tab.